Ravi has to get the billing module green before a release. He keeps a sticky note with two requirements, passing tests and no type errors, and re-reads it to Claude Code after every turn.

Both requirements fit in one `/goal` command, which sets a completion condition that Claude works toward across turns until a fast evaluator confirms it is met:

```
/goal all tests in src/billing pass, and the type checker reports zero errors
```

The wording works because the evaluator reads only the transcript, and test results and type checker output are things Claude produces there.

If the release plan changes midway and Ravi no longer wants Claude pursuing that condition, he cancels the goal:

```
/goal clear
```